**In-place summarization of earlier turns**

In-place summarization replaces earlier turns of a conversation with a shorter recap written into the history itself. On Claude models with preserved thinking, doing so invalidates every thinking block that comes later, where a thinking block is the thinking content Claude returns in an assistant turn. The Claude API request can then get a 400 error. Two features are recommended in place of rewriting the history: server-side context management and mid-conversation system messages.